**My move to our Claude Enterprise workspace failed. Can I just hit "Start fresh" to clear it and then redo it?**

Don't do that. "Start fresh" closes your personal Claude account without moving anything and can't be undone, so whatever hasn't moved yet wouldn't move at all.

When a move from a personal account to a Team or Enterprise organization fails, the first step is to try again. If the second attempt also fails, contact Support, and leave "Start fresh" alone while you wait for them to help.